**Blocked tools aren't blocked after an import**

A tool that a user blocked on the old device carries no such block after a move to a new device through a Claude Desktop on third-party (3P) import, because the import doesn't bring tool permissions along. This matters for local MCP servers, which the app attempts to launch immediately once the user adds them. Users add them in a second dialog shown for every import of a confirmed export file, where as many as five local MCP servers appear, each with its full command and environment variables.